**`NotFoundError` and its counterparts in other languages**

`NotFoundError` represents an HTTP 404 from the Claude API in three Anthropic SDKs: Python, TypeScript and Ruby. A bad model ID is a common trigger. The Java and PHP SDKs use the suffix `Exception` and call the class `NotFoundException`, while the C# SDK adds a prefix as well, giving `AnthropicNotFoundException`. A 404 is not retryable, so the handler should lead to correcting the request.